**What the provider says when earlier content changed**

Suppose an LLM gateway alters earlier request content, or a Claude Desktop update changes it, and a Claude Desktop on 3P session then sends its previous thinking blocks back. On a model with preserved thinking, which links each block to the content before it, the provider can respond with status `400`. You can recognize this case by the error message, which states that the block is `bound to a different conversation`.